**Inheriting an eval: one fix before any tuning**

Someone takes over an existing eval for a Claude app and plans to improve the score round by round. Looking at the data, they see that questions and expected outputs share one file. That has to change before the first round is run. Separating the two lets the evaluated model receive its prompts while the expected outputs are kept in the grader only. The step is part of isolating ground truth from the model under test.